Each camper's message to a campground help bot differs, while the park handbook ahead of it never does. The developer put the reuse marker on the camper's message, and now every request stores a new copy without ever reading an old one.

In prompt caching on the Claude Messages API, a cache write happens only at the block carrying `cache_control`. Marking a block that changes per request, such as a timestamp or the incoming message, writes a fresh entry each time and never hits. The breakpoint belongs on the last block that stays identical across requests, before anything that varies. A single one there is usually sufficient, as in this Python SDK call:

```python
client = anthropic.Anthropic()

response = client.messages.create(
    model="claude-opus-5-6",
    max_tokens=1024,
    system=[
        {
            "type": "text",
            "text": "[park handbook]",
            "cache_control": {"type": "ephemeral"},
        }
    ],
    messages=[{"role": "user", "content": "Are campfires allowed at the lake sites?"}],
)
```

Later requests read that same handbook entry.